Five summary figures sit below the company rows of a comparable company analysis, running from highest to lowest. With B7:B9 as a sample range, the Maximum is `=MAX(B7:B9)`, the 75th Percentile is `=QUARTILE(B7:B9,3)`, the Median is `=MEDIAN(B7:B9)`, the 25th Percentile is `=QUARTILE(B7:B9,1)` and the Minimum is `=MIN(B7:B9)`. They are required for every comparable metric, such as a margin, growth rate or multiple. Anthropic's comps-analysis skill in the anthropics/financial-services repository calls these rows the statistics block.